An open-source maintainer named Felix spent the morning refactoring a parser in his public GitHub repository. He had two local commits and a few edited files when he decided to hand the session over to run away from his laptop. Claude then behaved as though the refactoring had never happened.

Felix had used Continue in cloud, a Code feature of Claude Desktop. Version v20.24353.0 (2027-01-05) changed it for public repositories: Claude started in the cloud from what is on GitHub, without the user's uncommitted changes and unpushed commits. His two commits were unpushed and his edits uncommitted, so neither came along.

With a public repository, Felix has to push whatever Claude needs first. That means committing the edited files, pushing those and the earlier commits to GitHub, and then choosing Continue in cloud.